Step 5 of the skill creation process in skill-creator is called "Packaging a Skill." The skill-creator guide lives in the financial-analysis vertical plugin of Anthropic's anthropics/financial-services GitHub repository and explains how to build skills, modular packages that extend Claude's capabilities. At this step, a skill whose development is complete must be turned into a distributable .skill file, and that file gets shared with the user. Packaging follows Step 4, editing the skill, and comes before Step 6, iteration.